RAINN, the Rape, Abuse & Incest National Network, expanded beyond its traditional phone, online and text hotline to encrypted messaging platforms. It added Signal and WhatsApp as ways for survivors of sexual violence to make contact, and survivors do not have to give any information about who they are. In a Q&A with Anthropic, CTO William Bondurant described Telegram as coming soon.